**A pasted log taken for a pending result**

Sending every tool result in a `tool_result` block doesn't guarantee that Claude looks only there. On the Claude API, a log pasted by a user or a message forwarded by the application is sometimes read by Claude as the answer to an async call still in progress. A deploy, refund, or payment needs a gate in application code, because Claude's interpretation can't serve as one. The entry point in this case is outside text in a `user` message.